**Steering what Claude Code does**

Nadia runs a two-person startup and has written up two procedures for Claude Code: how to draft a changelog, and how to publish a release. She is happy for the changelog procedure to be used whenever it seems relevant, but she wants to be the only one who kicks off a release.

Claude Code offers two kinds of control over what it does. The non-deterministic kind, where Claude decides, covers the prompt, `CLAUDE.md` and skills that Claude picks up itself. The deterministic kind, which the user configures and Claude Code applies, covers hooks and the choice of which skills only the user can start.

Nadia can make the changelog procedure a skill that Claude picks up itself, and configure the release procedure as a skill only she can start.